Anthropic's model migration guides for Claude Platform, which explain moving from previous Claude versions to the latest models, number four. The first is the Claude Fable 5.2 and Claude Mythos 5.2 migration guide. The remaining three are the Claude Opus 5.6 migration guide, the Claude Sonnet 5.6 migration guide and the Claude Haiku 5.5 migration guide.